Static admission rules at a firewall or ingress controller need properties that never vary between legitimate requests. For webhooks sent by an MCP server, a rule can require `POST`, expect `application/json` as the content type, and look for `X-MCP-Subscription-Id`, `webhook-signature`, `webhook-timestamp` and `webhook-id`. Dropping traffic that misses any of those headers is permitted as inexpensive filtering, though real security comes from HMAC verification. These guarantees make up the delivery profile for WAF (web application firewall) and private-cloud deployments in the MCP Events extension, SEP-3415, a Final proposal created on 2026-10-05.